# Troubleshooting compaction on the Claude API

Compaction swaps older conversation turns for a compaction block, a summary that Claude writes on the server. It comes in two beta forms: on demand, where the application requests the summary, and at a token threshold, where the API compacts once input tokens reach a set trigger.

## A later turn needs a detail that the summary omitted

*Applies to compaction on demand.* The default summary can drop something that the task depends on afterward. Write a summarization prompt that names what must survive. The API uses that prompt in place of the default one, so the two are not combined.

## The conversation is long again after being compacted

*Applies to compaction on demand.* An existing compaction block at the start of the conversation does not prevent further compaction. Request a new summary once the history has regrown.

## Reinserted turns contain thinking blocks

*Applies to threshold compaction on Claude models with preserved thinking.* An application may pause after compaction and put recent turns back so that they stay verbatim. Those turns cannot keep their thinking. There are two remedies:

- Remove the thinking from the turns before reinserting them.
- Have the API discard it with this setting:

```text
prefix_mismatch_behavior: "drop_block"
```

Either way the thinking is gone. If it has to survive, on-demand compaction can retain it under certain conditions.

## The application uses message threads

Compaction on demand and message threads cannot be used together. A threaded application has to manage context another way, and threshold compaction is the remaining server-side kind to evaluate.